**Finding the files in a Zoom recording webhook**

To process every file of a finished Zoom cloud recording, a handler needs the list in `recording_files`, which sits in `payload.object` beside `uuid`, `host_email` and `topic`. The handler gets `payload` and `event` from the request body and reads those fields only when the event is `recording.completed`:

```javascript
const { event, payload } = req.body;

if (event === 'recording.completed') {
  const { uuid, recording_files, host_email, topic } = payload.object;
}
```

After working through the files it sends `res.status(200).send()`. This is the webhook example from the Recording Download Pipeline use case in the partner-built Zoom plugin in anthropics/knowledge-work-plugins.